Priya, a product designer, has a review on Thursday and no single document to bring to it. The decisions about her onboarding redesign are spread across a long Slack channel, two sets of meeting notes, and screenshots that colleagues kept pasting into chat. She has been copying fragments into a blank page by hand.

Claude Cowork fits this job. Claude Academy describes the workflow in a 10-minute use case called "Design spec from scattered threads", which turns threads, notes and screenshots into one review-ready spec. Priya gathers her files into one folder, points Claude at it, and gives a prompt that asks for a single design spec with named sections, quoted sources for decisions already made, and flagged contradictions. Claude reads the folder and writes the assembled spec back to it.